A professor who directs a housing clinic at a law school has eight students finishing in May and a new group arriving in August, with tenants' cases still open across the gap. She wants a consistent way to pass each file along.

Anthropic's GitHub repository anthropics/claude-for-legal contains a plugin called legal-clinic, titled Claude for Law School Clinics, and one of its skills covers this. Running `/semester-handoff` produces two kinds of document: a transition memo for each active case and a single cohort summary. To build them, it reads the clinic's deadlines, client communications and case history. The purpose is for the departing students to hand their work cleanly to the incoming ones. As with everything the plugin produces, these outputs are drafts for student analysis and attorney review.